**I pay for Claude Pro and I've been hunting through my settings for the switch that lets Claude control my mouse and keyboard through computer use. A friend said it's in there somewhere. Where is it?**

Your friend is mistaken about this feature. Computer use, the beta capability that lets Claude interpret screen content, move a cursor, click and input text, is currently available only to Anthropic's commercial customers using the Anthropic API. It also isn't something that works by flipping a setting: a developer must build it and enable it. If your organization is a commercial customer with Anthropic API access, a developer there is the person who would set it up.